**Avoiding off-by-one errors when displaying Claude citations**

Highlighting one page or one block too many comes from reading a citation's end value as included. In the Claude API, a PDF citation running from 2 to 4 covers pages 2 and 3, with pages counted from 1. A custom content citation running from 0 to 2 covers the first two items of that document's `content` list. A plain text citation running from 0 to 20 covers characters 0 through 19. Characters and blocks are 0-indexed, pages are 1-indexed, and every kind uses an exclusive end.